**Starting `cma-server` on Docker Compose after a restore**

`cma-server` is the service to start after restoring a self-hosted Claude Managed Agents database on Docker Compose; don't start the whole stack. With `docker-compose.scale.yml`, also start its load balancer, `lb`. Compose passes `ANTHROPIC_API_KEY`, `ANTHROPIC_AUTH_TOKEN`, and `ANTHROPIC_BASE_URL` to `cma-server`, so work in a terminal where they aren't set. Export `COMPOSE_FILE` there if you exported it for the stack. If you replaced the server API key, first put the new key in the `.env` file of the release that you're starting, or the old key works again:

```
CMA_SERVER__API_KEY=<new key>
```